**A vaulted secret can't be read back through the API**

An application that plans to recover a stored token by fetching its vault credential from Claude Managed Agents will not get the value, because API responses never include the secrets that were supplied. This holds whether the secret went in as `secret_value`, `client_secret`, `refresh_token`, `access_token` or `token`. Each of those credential fields is write-only.